**Allowing only the official marketplace and your own**

Organizations that restrict Claude Code plugins commonly permit the official marketplace plus the marketplace they maintain themselves. Limiting these plugin catalogs leaves another route open, because a user can still load a plugin straight from a folder on disk or from a URL. An administrator closes that route with a second managed setting, `disableSideloadFlags`, deployed together with the lockdown.